**Q: I force Claude to call a tool on each turn, and sometimes it calls the wait tool instead of one of mine. Bug?**

No, that is expected with async tools on the Claude Messages API. The wait tool is the tool Claude calls to wait on async work, and a forced choice can pick it. Code that assumes a forced turn always yields one of your own tools needs a branch for the wait call.

Forcing tool use is otherwise supported with async tools, on one condition: the model and the thinking setting must allow forced tool use in the first place. Async tools don't lift that restriction, so check both before relying on a forced call.